**Q: Rust MCP client calling the Messages API with reqwest. Minimum request and response structs?**

Two short structs cover it in the Rust client from the Model Context Protocol (MCP) client tutorial, which calls Anthropic's Messages API directly:

```rust
#[derive(Serialize)]
struct MessagesRequest<'a> {
    model: &'a str,
    max_tokens: u32,
    messages: &'a [Message],
    tools: &'a [ToolDefinition],
}

#[derive(Deserialize)]
struct MessagesResponse {
    content: Vec<Value>,
}
```

The outgoing `MessagesRequest` derives `Serialize` and carries four fields: `model`, `max_tokens`, `messages` and `tools`. Here `Message` is one conversation turn, and `ToolDefinition` is an MCP tool converted to Messages API form. The incoming `MessagesResponse` derives `Deserialize` and models only `content`, a list of raw `serde_json::Value` blocks. Keeping the blocks raw lets the client send them back verbatim on the next request.